A product manager writes long, structured requests in the Claude Code CLI and keeps sending them early by reflex. She would prefer Enter to behave as it does in a word processor, with a deliberate key combination for sending.

This is a job for Claude Code's keybindings file, which controls the keys Claude Code itself responds to. Two actions are involved: `chat:newline` inserts a line break, and `chat:submit` sends the message. By default Enter submits. To swap the behavior, she maps `chat:newline` to Enter and `chat:submit` to Shift+Enter. The same approach binds newline to any different key she prefers.

Shift+Enter support still varies by terminal emulator. It works without setup in terminals such as iTerm2 and Ghostty, needs `/terminal-setup` in VS Code, and is not available in gnome-terminal or JetBrains IDEs, so she should check her terminal before relying on it.